With nonessential traffic turned off in Claude Code, a gateway operator can still see a `/v1/models` request arrive when a session starts. This is expected behavior, because the call's only destination is the organization's own gateway. The request comes from gateway model discovery, the opt-in feature that lists a gateway's models in the `/model` picker once `CLAUDE_CODE_ENABLE_GATEWAY_MODEL_DISCOVERY=1` is set for a gateway in the Anthropic Messages format.